**Q: Our repo's `.claude/settings.json` has `defaultMode: "bypassPermissions"` and it used to work. Now it does nothing. Should I move it to `settings.local.json`?**

Moving it there won't help. Claude Code 2.1.257, released September 1, 2026, began ignoring `defaultMode: "bypassPermissions"` in both `.claude/settings.json` and `.claude/settings.local.json`. The value `"auto"` is ignored in those two files in the same way.

Three routes remain if you want `bypassPermissions` as the permission mode. You can set it in your user settings, it can be set in managed settings, or you can pass the `--permission-mode` flag when you start Claude Code. Any of these works where the two project-level files no longer do.